Several 404s in a row, after earlier 200s, leave you with open items for an organization that the Compliance API's Security posture endpoint is no longer returning results for. Those items are mismatches between stored attestation activities and current results, plus placeholders, the records kept where one side had nothing to match. Close all of them with no review, whatever caused the 404s, and escalate the organization to a person a single time. Each daily run still calls the endpoint for it. If a 200 returns, reopen the closed items. This is how the daily Security posture check handles an organization that stops answering.